The logs at a museum's IT office show hundreds of calls about staff questions to Claude and none about tools or files. The developer suspects a bug in his parser and has spent a morning hunting for it.

Settings are the first thing to check. With Inference hooks (Claude Enterprise organizations only), Anthropic sends requests called frames to an AI security server, the HTTPS service that allows or denies each one. The prompt frame goes out once per governed inference request, but two kinds depend on organization settings. Tool call frames are sent only where **Validate tool calls** is on, and file frames only where **Check files** is on.

If the museum wants those checkpoints, both settings have to be on. His server should also work when a kind never shows up, because an organization can receive some frames and not others.